**I'm new to this. How many skills come with the Hugging Face Skills plugin, and what does each one do?**

There are 8 specialized skills in Hugging Face Skills, a plugin in the Claude plugin marketplace. They cover these areas:

1. Model training
2. Dataset creation and management
3. Model evaluation
4. Compute job execution
5. Experiment tracking with Trackio
6. Research paper publishing
7. Reusable tool building
8. Hub operations via the HF CLI, the Hugging Face command-line interface

The listing says skills can be invoked with natural language prompts, such as "Create a new dataset for instruction tuning". It also gives slash commands for training, datasets and evaluation, including `/hugging-face-datasets` for managing datasets.